`agent_identity.direct.audiences`, a setting in self-hosted Claude Managed Agents, must not contain any authorization server token endpoint when you set up workload authorization grants (beta), the signed JWTs that your server trades for per-agent OAuth tokens. If a token endpoint were listed, an MCP server could offer an agent token at that endpoint as a grant.